**Q: Surely Confluence Cloud has an endpoint that shows what changed between two revisions of a page? I assumed I was just missing it in the docs.**

You aren't missing it. According to the Confluence Cloud REST API reference in the confluence-api skill of Anthropic's claude-tag-plugins repository, there is no diff endpoint. To compare two versions, you fetch both and diff their bodies client-side, in your own code. For a page, call `GET /api/v2/pages/{id}/versions/{versionNumber}` once for each version number. Each response is one historical version including its body. The page's history at `GET /api/v2/pages/{id}/versions` shows which versions there are to compare.